Credentials for Claude on Amazon Bedrock's `bedrock-runtime` endpoint can be given to the C# client explicitly, or they can come from `AnthropicBedrockCredentialsHelper.FromEnv()`. That endpoint is the one with the `InvokeModel` API. In the Anthropic C# SDK, Bedrock support is a separate NuGet package named `Anthropic.Bedrock`, and the client in it that matches `bedrock-runtime` and takes either kind of credentials is `AnthropicBedrockClient`.